When a Zoom access token succeeds on one REST API endpoint and fails on another, the first thing to examine is the type of OAuth app involved, either Server-to-Server OAuth or User OAuth. Having the wrong app type is the #1 cause of a token that "works for endpoint A but not endpoint B". That ranking is the claim of the Token + Scope Playbook, a troubleshooting file shipped with the partner-built Zoom plugin for Claude.